**The four `ANTHROPIC_GOOGLE_CLOUD_*` variables**

`ANTHROPIC_GOOGLE_CLOUD_*` is the prefix shared by the environment variables that configure the beta SDK client for Claude Models on Google Cloud (Anthropic managed):

| Variable | Setting |
| --- | --- |
| `ANTHROPIC_GOOGLE_CLOUD_PROJECT` | Project ID |
| `ANTHROPIC_GOOGLE_CLOUD_WORKSPACE_ID` | Workspace ID |
| `ANTHROPIC_GOOGLE_CLOUD_LOCATION` | Location |
| `ANTHROPIC_GOOGLE_CLOUD_BASE_URL` | Base URL |

Any of these loses to a value that you pass when you create the client.